At 60-90 minutes, gathering data is the longest of six steps in a workflow for producing a peer comparison spreadsheet. It follows a 30-minute structure setup and precedes building formulas (30 minutes), adding statistics (15 minutes), quality control (30 minutes) and, last, documentation (15 minutes). The sequence and its time estimates belong to the comps-analysis skill, which Anthropic provides in the market-researcher plugin of its financial-services repository.